**Anthropic Terraform provider 0.2.0: silent string comparisons**

After an upgrade to Anthropic Terraform provider 0.2.0, which turned string settings into objects, a string comparison left unedited gives no error from `validate` or `plan`. `model.effort == "high"` is always `false`, and `model.effort != "low"` is always `true`. As a result, this line plans to destroy the resource it is on:

```hcl
count = model.effort == "high" ? 1 : 0
```

For that reason the first plan should be read before it is applied.